Kristy Crabtree is the global lead of technology for programs at the International Rescue Committee (IRC), the humanitarian aid organization. When Anthropic interviewed her for a customer Q&A, she had spent 15 years at the IRC, working where humanitarian programs and technology meet. The conversation covered a pilot in Burkina Faso that uses Claude to turn inconsistent frontline health data into offline dashboards.